**Checklist: supplying MCP tunnel credentials by hand**

Two secrets must exist before a manually provisioned MCP tunnel on Claude Platform can carry traffic. MCP tunnels, which are in research preview and need an access request, let Anthropic's back end reach MCP servers in a private network. The containers you run for this are cloudflared (the connector that dials out) and the proxy (the router in front of your servers), together called the tunnel stack.

Each container has its own credential. cloudflared authenticates its outbound connection with the **tunnel token**. The proxy presents a **server certificate**, signed by a certificate authority (CA) registered on the tunnel, during the inner TLS handshake.

In the manual flow, you do all of the following yourself:

1. Open the Claude Console and copy the tunnel token.
2. Generate a CA and a server certificate signed by it. A tool such as `openssl` works for this.
3. Register the CA in the Console.
4. Give the token and the certificate to the stack as secrets.
5. On Helm, select External mode, because the chart defaults to `setup.enabled: true`:

```yaml
setup:
  enabled: false
```

In this mode the setup component, the binary that otherwise provisions credentials, does not run. Instructions for these steps appear under the tab labeled **Without programmatic access**.

Steps 2 and 3 support inner TLS, a second TLS handshake between Anthropic's back end and your proxy that travels inside the tunnel's plaintext WebSocket stream. The certificate has to be signed by the same CA that you registered. You alone hold the private key, which is the reason the transport provider cannot read request or response payloads.